**Q: I'm putting together a little tool that brings our existing files into Zoom Docs, and the permission names are making my head spin. Which ones deal with importing?**

Three classic OAuth scopes (the named permissions that Zoom ties to its APIs) relate to import, as listed in the Zoom plugin's classic scopes reference in the anthropics/knowledge-work-plugins repository:

- `docs_file_uploads:write` covers "Create file upload for docs import or attachments".
- `docs_import:write` covers "Create a new file by import".
- `docs_import:read` covers "Get file import status".

Each also has an `:admin` variant with the same description and the same API: `docs_file_uploads:write:admin`, `docs_import:write:admin` and `docs_import:read:admin`. That makes six scopes in all, two for uploading, two for creating a file by import and two for checking the import task's status.